`UserProfileId` is a parameter of the Enterprise Frontier Safeguards (EFS) CloudFormation storage template. Its default is empty, and a non-empty value begins with `uprof_`. Set it whenever the bucket serves one customer of a company that offers Claude to its own customers; such a bucket should not be deployed without it. With a value, the IAM roles accept only the calls Anthropic makes for that customer. With none, they accept Anthropic's calls for the whole organization, and those can cover the company's other customers.